**Q: If the claude-for-manufacturing intake step comes back with "no bid", that kills the quote, doesn't it? And what happens when only some parts look worth bidding?**

A `no_bid` does not stop it. Under the plugin's intake form contract, which governs what `customer-inquiry-intake` hands to `quote-build`, a `recommendation` of `no_bid` is a recommendation, not a decision. `quote-build` proceeds if the estimator says to. The human ruling is a separate field, `bid_decision_state`.

The mixed case appears as a `recommendation` of `partial`. There, `quote-build` reads `line_recommendation` for each line and quotes the lines whose decision is not `declined`.